**Multiagent orchestration limits on Amazon Bedrock**

Multiagent orchestration in Claude Managed Agents on Amazon Bedrock (beta) is limited to the `coordinator` type. The `multiagent_20261001` type is not available, and advisors aren't either. Dynamic workflows are also missing on Amazon Bedrock. AWS's Add tools and skills page has sample requests that use the `coordinator` type, and in a coordinator's session the subagents run as the session's IAM role, not their own agent's role.